A cleaned dataset is only useful once the application can fetch it from the agent's sandbox. In Claude Managed Agents, which is in beta, that depends on where the agent saves it. One directory is exposed through the Files API with the session as its scope: `/mnt/session/outputs/`. If the dataset is missing from the first listing, list again after a short delay. Once it appears, its upload is complete, and the Python SDK can download it, where `files` holds the session's file listing:

```python
content = client.files.download(files.data[0].id)
content.write_to_file("output.txt")
```